# Code review: labeling where Claude Tag channel settings come from

A teammate wrote a Python helper for the parsed JSON body returned by the beta Claude API endpoint Get Slack Channel (`GET /v1/organizations/claude_tag/slack_channels/{id}`). Its job is to report the origin of each Claude Tag setting.

```python
def report(channel):
    for name, value in channel["settings"].items():
        origin = "inherited" if value is None else "own"
        print(name, value, origin)
```

**Comment 1: the null check is the wrong test.** It is true that, when `include_inherited` is `false` or absent, `settings` contains what the channel stores, and a null there means the setting is unset on the channel and inherited. With `include_inherited=true`, though, `settings` shows what applies after higher settings levels are considered. The `sources` object names the level behind each value in both modes, and the API expects callers to separate own values from inherited ones by source.

**Comment 2: one member of `sources` has a different shape.** Anthropic's sample response gives `settings` six keys: `enabled` (`true`), `environment_id`, `guest_policy` (`{"type": "allow"}`), `instructions`, `model` and `reply_mode` (`{"type": "automatic"}`). `sources` repeats the same six names. Five of them hold one object of the form `{"slack_channel_id": "...", "type": "slack_channel"}`, while `sources.instructions` holds an array of such objects.

**Suggested rewrite:**

```python
def report(channel):
    for name, value in channel["settings"].items():
        source = channel["sources"][name]
        entries = source if isinstance(source, list) else [source]
        print(name, value, entries)
```

The revised helper prints the source data next to each value and treats the `instructions` array and the single objects alike.